A developer who wants Claude Code to look up Claude Academy courses and tutorials points it at the MCP (Model Context Protocol) endpoint https://academy.claude.com/mcp over HTTP:

```
claude mcp add --transport http claude-academy https://academy.claude.com/mcp
```

To verify the result, type `/mcp` inside Claude Code and look for the server listed as connected. What has been installed is the Claude Academy connector, which is read-only and needs no account or sign-in.